Your team operates MCP servers and wants them to receive agent tokens from self-hosted Claude Managed Agents. The server needs two details about that receiver: its audience URL and the URL prefixes where its MCP servers live. Record them as the `audience` and `urls` fields of a new entry in `agent_identity.direct.audiences`. An environment variable can't carry this list. Edit `compose.config.yaml` on Docker Compose, or the `server.config` value of the server Helm chart on Kubernetes, and then restart the servers.